**Q: Writing a pre-launch checklist for our Claude Platform OAuth client. What applies to every single authorization, no exceptions, on the way out and the way back?**

Two items belong on that list. Outbound, each authorization request must use PKCE (RFC 7636) with the `S256` method; a missing PKCE challenge gets `invalid_request` from the PAR or token endpoint, and a `code_verifier` that doesn't match at the code exchange gets `invalid_grant` and uses up the code.

Inbound, every redirect to your app carries an `iss` parameter, defined by authorization server issuer identification (RFC 9207). Error redirects include it as well, alongside `error`, `error_description`, and `state`, so make sure your callback handler accepts it. Claude Platform OAuth is a beta, and these details can change.